Kenji is about to stop his team's self-hosted Agent Proxy for Claude Code from taking secrets saved on claude.ai, and he worries the change will also cut sessions off from the Anthropic API or break the credentials whose values sit on the proxy's VM.

Neither happens. With `SELF_HOSTED_AGENT_PROXY_ACCEPT_INLINE_SECRETS` set to `false`, the proxy itself refuses any such value it's sent: a secret saved in the organization's settings, a header value from a bundle rule, an OAuth sign-in token, or a token made from a saved private key or service account key. It still gets the Anthropic tokens it keeps, which are the runner and session tokens that the Anthropic API accepts directly. Credentials that use a secret reference, a `secret:<id>` naming an entry in the proxy's secrets file, also continue to work.